A recruiter at a toy retailer has been handed a request to fill a new internal AI team, with no job descriptions attached. She needs to know which kinds of people to look for and what each would contribute.

Anthropic's Enterprise AI Transformation Guide for Retail lists three kinds of members for an AI center of excellence, its term for a specialized team that sustains and expands AI capabilities. Technical architects understand system integration and data flows. Domain experts from each major function translate business needs into AI opportunities. Data scientists optimize model performance and identify emerging capabilities. The recruiter can write a role description for each of the three and make sure every major function is represented by a domain expert.